**One script, one Compliance Access Key: it lists organizations and then lists plugins for each. Which rate limits am I drawing on?**

The plugin calls are counted on the Admin API's side. Plugins and plugin marketplaces are served by the Plugins API, which belongs to the Admin API, and reads there count against the Admin API's rate limits. They don't count against the Compliance API's limits, even though you authenticate them with a Compliance Access Key holding `read:compliance_org_data`. Pace the plugin half of your script with the Admin API's limits in mind. Each plugin read covers a single organization, so looping over your linked organizations multiplies the number of calls that count against those Admin API limits.